Maieutic is an IDE (a coding environment) designed to make students slow down at key moments. Paula Vásquez-Henríquez built it for the Built with Opus 4.7 hackathon. Before writing code, students must describe in plain language what their program should do. Claude asks targeted clarifying questions and keeps the editor locked until this spec is detailed enough that a competent programmer could implement it without guessing. Students then write Python with autocomplete off. A chat panel answers reference questions directly but responds to reasoning questions with counter-questions rather than fixes.